A person who wants Claude's help working out which parts of a task to hand to an AI can begin by naming the task and asking to discuss how to split it. One wording, with a placeholder where the task goes, is:

```
Hi Claude, I'm preparing how to [insert task] and want to discuss with you what a delegation plan may look like for figuring out which parts I should delegate to an AI like you vs. not. Can you help me with this?
```

This is the sample opening message from the Delegation exercise in Claude Academy's AI Fluency Framework Foundations course.